Before launch, a pet-supply store's team wrote eval cases for a product-question bot on the Claude API. Nearly all ask about dog food ingredients. Three months later, a manager wants to cite the 90% score as evidence of how the bot serves shoppers.

Whether that number transfers depends on the eval having a realistic case distribution. The check is small: take a handful of cases and compare them with production traffic. The developer pulls recent live questions and finds aquarium gear, harness sizing and delivery timing, often typed as fragments.

An obvious divergence like this should be named up front, so that readers can calibrate how far the results transfer. The report can open with a plain sentence: the cases are mostly full-sentence dog food questions, while live traffic spans many categories in shorter wording. The 90% follows that statement.